**Why does the Claude desktop app on Linux make me log in again every single time I open it? There's a notice saying my sign-in won't be saved.**

Claude Desktop on Linux (beta) keeps your sign-in in your desktop's keyring, such as GNOME Keyring or KDE Wallet. When the app can't reach an unlocked keyring, it shows "Your sign-in won't be saved on this device", and you have to sign in at each launch.

If a keyring is installed but locked, unlock it. A missing keyring, or two conflicting keyrings on KDE Plasma, can cause the same notice. After any keyring fix, restart the app and sign in. Then quit Claude Desktop and launch it once more to confirm that it opens with you still signed in.